At an amateur observatory, a Claude agent's sandbox runs on the club's own server. A member wrote a timer script that checks for new work all night, plus a second script that copies the agent's observing notes back and forth.

Self-hosted sandboxes in Claude Managed Agents, meaning sandboxes that the customer runs, come with pieces for both jobs. The `ant` CLI, Anthropic's command-line tool, has two worker commands for them:

```
ant beta:worker poll
ant beta:worker run
```

Webhook-driven wake is supported too, so a webhook can take over the timer's role of waking things up.

For the notes, self-hosted sandboxes support memory stores. The identifiers involved are `ANTHROPIC_WORK_SECRET`, `memory_sync_interval` and `memory_sync_deletions`.